The only lawyer at a growing manufacturer has already described her company while setting up one legal plugin. As she installs a second, she would rather not explain the business again.

Plugins in Anthropic's claude-for-legal repository share one company profile:

```
~/.claude/plugins/config/claude-for-legal/company-profile.md
```

The cold-start-interview skill of the commercial-legal plugin looks for this file. If it exists, Claude is told to read it and show a one-line confirmation of her name, practice setting, company, industry and jurisdictions; saying "update" changes the shared profile. Once she confirms, the company questions are skipped. If the file doesn't exist, the skill asks those questions, writes the profile following `references/company-profile-template.md` in the plugin root, and tells the user: "I've saved your company profile — the other legal plugins will read it and skip these questions."